Before an annual conference, Amara, an events technologist, lists the Zoom calls her script will make: create sessions, add attendees, fetch recordings and pull a usage report. She needs to know which calls have the tighter speed limits.

Zoom sorts endpoints into categories, each with its own rate limit, and the Zoom plugin's rate limiting guide in Anthropic's knowledge-work-plugins repository gives examples. Light includes Get A Meeting, Get Meeting Recordings, Add Meeting Registrant and Update A Meeting. Medium includes Create Meeting, List All Recordings, Get Past Meeting Participants and List Meetings. Heavy includes Get Daily Usage Report and List Devices.

For Amara, adding registrants is Light, creating meetings is Medium and the daily usage report is Heavy. Similar names can differ: Get Meeting Recordings is Light, while List All Recordings is Medium. She should pace each step by its own category.